**Finding edits versus measuring enforcement**

Two goals call for two setups in Claude API preserved-thinking work. To find places where production code edits earlier history, send the beta header alone:

```
anthropic-beta: thinking-binding-controls-2026-08-01
```

If the request returns no error, all thinking blocks are kept and each failure is recorded as `thinking_mismatch_allowed`. To learn what enforcement costs, that run is no use, because no reasoning was lost in it. An enforcement test must also set `thinking.block_binding.prefix_mismatch_behavior`.